A fitness-journal app links each workout history to the identifier in a user's Claude account login token. The team needs to move from ES256 to RS256 signatures and fears that identifiers will change or stored refresh tokens will stop working.

Neither happens in Sign in with Claude, a Beta Service. Changing **ID token signing algorithm** on the app's **Settings** tab in the Claude Console doesn't change the ID token's `sub` claim, and it doesn't revoke refresh tokens. Workout histories keyed on `sub` still match, and existing refresh tokens remain unrevoked.

The switch does apply to refreshes as well as sign-ins, so the code that verifies ID tokens from a refresh must handle the new algorithm too. The change takes effect within 2 minutes. Before then a token might use ES256 or RS256, so the app accepts both if it can.